Chess coaches ask an opening-prep agent to study five upcoming opponents, and it plods through them one after another until its context is crowded with game records. The developer wonders whether the agent could clone itself, one clone per opponent, and whether clones would spawn clones of their own.

Claude Managed Agents (beta) offers the roster entry `{"type": "self"}` for this. A roster is the list of agents a coordinator may delegate to, and this entry lets it spawn copies of itself for self-contained sub-tasks and then combine their reports. In the Python SDK it goes inside the agent's `multiagent` block:

```python
"subagents": {"type": "enabled", "predefined_agents": [{"type": "self"}]}
```

Every copy shares the coordinator's model, system prompt and tools, with one exception: a copy cannot delegate further. Each works in its own thread with a fresh context window, and only its report on the opponent returns to the coordinator.